**How `enforcement_status[]` affects pagination**

`enforcement_status[]`, the filter by enforcement status on the Claude API's `GET /v1/user_profiles`, changes what a page can look like. The service examines a bounded number of profiles in each request. As a result, a filtered page may contain fewer profiles than the `limit` parameter allows, or none at all, while still carrying a `next_page` cursor. The listing is complete only when `next_page` is `null`.